**Resubmitting an MCP connector that Anthropic sent back or declined**

Neither a request for changes nor a declined listing closes off an MCP connector's route into the Claude directory. With the status **Changes requested**, the developer deals with Anthropic's note and submits again. With **Not approved**, the developer learns the reasons from Anthropic's notes and may edit the listing and submit again. The notes for both statuses are read in the developer portal by selecting **View feedback**.